**Q: What cleanup does the Zoom plugin's manual RTMS example do when a stream stops, and what happens if signaling closes partway through?**

On an RTMS stopped webhook event, the manual WebSocket example in the Zoom plugin for Claude (anthropics/knowledge-work-plugins) looks up the signaling and media WebSockets for that `rtms_stream_id`, closes both, and deletes the stream from its connection and session maps:

```javascript
if (signalingWs) signalingWs.close();
if (mediaWs) mediaWs.close();

signalingConnections.delete(streamId);
mediaConnections.delete(streamId);
activeSessions.delete(streamId);
```

Reconnection after a signaling close is not implemented. The signaling `close` handler logs the code and reason, removes the socket from `signalingConnections`, and ends with the comment `// Implement reconnection logic if needed`. An integration that needs to reconnect has to add that logic itself.